Elena reviews a colleague's design for the service that will front their inventory system for Claude. The design says, "Anthropic tests our service when we hook it up, so we don't need to look at whose token each request carries." She suspects two separate things are being confused.

She is right. A Claude Tag gateway, the service a company runs between Claude and its internal systems, involves two checks with similar names. The **subject check** belongs to the gateway: it is applied to every token received and confirms that the token belongs to your organization. The **connection check** belongs to the console: it happens once, at the time you connect the gateway, and confirms that the gateway really performs the subject check. Passing the connection check therefore relieves the gateway of nothing, and Elena's colleague still has to write the per-token logic.